**Q: How do I send all my eval cases to several Claude models in one go with the Python SDK?**

Use the Batch API and create one batch that holds a request for every pairing of model and case. Each request has a `custom_id`, the label you later use to match results, and a `params` object with the model, `max_tokens` and messages:

```python
batch = client.messages.batches.create(
    requests=[
        {
            "custom_id": f"{case['id']}_{model}",
            "params": {
                "model": model,
                "max_tokens": 1024,
                "messages": [{"role": "user", "content": case["prompt"]}],
            },
        }
        for model in MODELS
        for case in CASES
    ]
)
```

With 50 cases in `CASES` and three models in `MODELS`, the batch holds 150 requests. Joining the case ID to the model keeps each `custom_id` unique in the batch, which is required.